**Up to 1080p with direct peer-to-peer streaming**

Up to 1080p HD video, and improved performance for direct streaming, are the benefits that the Zoom plugin for Claude attributes to one initialization option in the Zoom Video SDK for Web. By the plugin's account, the option provides direct peer-to-peer streaming. It is set when the client is initialized, alongside `patchJsMedia`:

```javascript
await client.init('en-US', 'Global', { patchJsMedia: true, webrtc: true });
```

The option is `webrtc: true`, and the feature it enables is called WebRTC mode.